**The `always()` steps in Claude Code Action's `action.yml`**

`action.yml` in Claude Code Action (anthropics/claude-code-action) contains separate `always()` steps for token revocation and for SSH signing cleanup. The GitHub App token is obtained early in a run and revoked in one of these steps. Both jobs stay outside the entrypoint `src/entrypoints/run.ts` for a reason given in the repository's CLAUDE.md: if token revocation were moved into `run.ts`, it would not run when the process crashes, and the same holds for SSH signing cleanup.